# News Tools and Media Tools in the CNA TAIWAN NEWS Connector: A Comparison

The CNA TAIWAN NEWS connector (中央社新聞), listed in the Claude marketplace, lets Claude query the proprietary database of Taiwan's CNA so that answers trace back to original news articles. It requires an active account, meaning a registered subscription plan. Two groups of its tools, four in each, can be set side by side: the news tools and the photo and video search tools.

| | News tools | Photo and video search tools |
|---|---|---|
| Number of tools | Four | Four |
| Names | `cna-news-latest-category`, `cna-news-latest-newslist`, `cna-news-qsearch`, `cna-news-single` | `cna-photo-search`, `cna-video-news-search`, `cna-newscast-search`, `cna-video-footage-search` |
| Shared naming pattern | All begin with `cna-news-` | All begin with `cna-` and end in `-search` |
| Related figure in the listing | More than four million news releases | More than three million news photos |

Within the news group, two names contain `latest`, namely `cna-news-latest-category` and `cna-news-latest-newslist`, while the remaining pair are `cna-news-qsearch` and `cna-news-single`. The media group has one name for photos, `cna-photo-search`, and three for moving images, which mention video news, newscasts and video footage.

Two names are easy to misfile. Although `cna-video-news-search` and `cna-newscast-search` both contain the word "news," they sit with the photo and video searches rather than with the four `cna-news-` tools.

The listing gives one more quantity that falls outside this table: over forty thousand world yearbook entries. It states counts for releases, yearbook entries and photos, and it gives no count for video.